Image content, marked by the `type` value `image`, adds visual information to a prompt message in the Model Context Protocol (MCP), version 2026-07-28. A prompt message is part of a prompt template that a server provides. The image itself goes in `data` and its format in `mimeType`:

```json
{
  "type": "image",
  "data": "base64-encoded-image-data",
  "mimeType": "image/png"
}
```

The image data MUST be base64-encoded and include a valid MIME type. Image content enables multi-modal interactions in which visual context is important.